**Q: I run a shared gateway in front of several MCP servers. When is it okay for the gateway to cache one `tools/list` response and hand it to different callers?**

Look for `"cacheScope": "public"` in the result. In the Model Context Protocol (MCP) 2026-07-28 schema, `cacheScope` is a field of `ListToolsResult`, the result of `tools/list`, and the value `"public"` says that the response does not contain user-specific data.

For such a response, any client or intermediary MAY cache it and serve it across authorization contexts, for example to callers using different access tokens. A shared gateway and a caching proxy both count as intermediaries. This permission applies only to `"public"`. If the value is `"private"`, caches MUST NOT be shared across authorization contexts.